**Diagnosing why a batched request has no answer and no error**

Occasionally a line of Claude Message Batch output holds neither a message nor an error, because the request never went to the model at all. To explain it, ask who ended its chance to run. If a user canceled the batch first, the result type reads `canceled`. If nobody intervened and the batch hit its 24-hour expiration, the type is `expired`. In either case the Message Batches API leaves that request off your bill.